On Microsoft Foundry, Claude Platform on AWS and the Claude API, a fallback credit retry (beta) isn't locked to the effort setting of the request that was refused. It may set a new value, supply one where none existed, or omit it. Two situations rule this out: a token from a message thread, and a retry that also has to drop `output_config.task_budget` or `thinking`. The setting in question is the top-level `output_config.effort`.